Underwriters overseeing every decision while four agents divide the work is a scenario described in Anthropic's case study "Reinventing commercial underwriting." A collaboration agent would combine the output of three others, which handle submission intake and data extraction, risk checks against underwriting guidelines, and pricing benchmarks against portfolio targets. The scenario was under consideration rather than deployed. It was one example of the teams of purpose-built agents that AIG was exploring, to be built and deployed with Anthropic's help so as to amplify its underwriting teams.